`dv360-attribution-reconciliation` is a skill included in Display & Video 360 Skills - Automations.app, a plugin in the Claude marketplace with 12 AI agent skills for Google Display & Video 360 (DV360). Its listed job is to reconcile DV360 performance with other reporting. The listing names Floodlight, Campaign Manager 360, commerce or analytics reports as what DV360 performance is reconciled with.